**Planning commands that nothing reviews**

A shell command can run during planning in Claude Code without you being asked and without the auto mode classifier model looking at it. This happens in plan mode when the session is an interactive terminal session and bypass permissions is available in it. The case outranks the other plan-mode rules for shell commands, so it applies whether or not auto mode is available or `useAutoModeDuringPlan` is on. A few actions still prompt there, and such commands are able to modify files.